**Q: Sentry triage quickstart (claude-quickstarts): what do `start.sh` and `setup.sh` each do?**

`./start.sh` installs or updates the Sentry plugin for Claude Code, through `.claude/settings.json`, and launches a guided setup. The Claude Managed Agents resources come from the second script:

```bash
./agents/setup.sh --org <slug> --project <slug>
```

It does three things. It writes the two slugs, which are not secret, to `sentry-config.json`. It runs `ant apply` to create the agent, the environment and the vault that will hold the credential, and these are recorded in `claude-lock.json`. Then it runs `oauth_setup.py`, which turns your browser grant to Sentry into an `mcp_oauth` credential in the vault and probes the new credential with `mcp-oauth-validate`.